**What MCP functionality do I give up in Claude Code if feature-flag fetching is off?**

Several pieces. Claude Code enables some features through flags it fetches from Anthropic, and it can skip that fetch on third-party providers or with variables like `CLAUDE_CODE_DISABLE_FEATURE_FLAGS`. Without the fetch:

- MCP events can't be used.
- `claude mcp add --web` won't run.
- File transfers can't send files to a connector in a local session.
- MCP tasks don't work outside an interactive terminal session, nor from a subagent.
- Skills from MCP servers are unavailable.

That last item has an exception. On a cloud provider where an administrator has turned them on, skills from MCP servers work with Claude Code v2.1.347 or later.